Four modules divide up corporate work in Anthropic's Corporate Counsel Plugin. Deals that buy, sell, invest or divest business units fall under M&A; meeting prep, minutes, resolutions and committee management under Board & Secretary; SEC reporting, the disclosure committee, §16 filings and insider trading under Public Company; and subsidiaries, registered agents, the cap table and annual filings under Entity Management. Users say which ones belong to their regular work in a 1–2 minute step, Part 0.5 of the `/cold-start-interview` skill in anthropics/claude-for-legal.